OAuth tokens, client secrets and stdio `env` values that the MCP Inspector wrote to disk on a host with no keychain can be moved off disk without re-entering them. Install libsecret or start a Secret Service such as `gnome-keyring`, then start the Inspector again. It picks the OS keychain and migrates what the secrets file held, keeping any existing keychain value where the two conflict. Deletion waits until all entries are accounted for, and an undecryptable file stays where it is. This automatic move from the file store to the keychain is the Inspector's keychain hand-off.